`always_ask` is a permission policy in Claude Managed Agents. Anthropic's launch-your-agent skill names it as the mechanism for a founder who says "Ask me before it runs commands / posts anywhere": the policy goes on `bash` or on the relevant `mcp_toolset`, the toolset for a connected MCP server. MCP already defaults to ask. The policy comes with a condition, which is that the founder needs an interface that surfaces the confirmations.